`httpx2` is the HTTP library underneath v1 of the Anthropic Python SDK. It is an API-compatible fork of `httpx`, maintained by the Pydantic team, and serves as a drop-in continuation: the classes are the same, the behaviour is the same, and security fixes are included. The SDK's `0.x` releases used `httpx`, which is no longer actively maintained.